Deploying Claude Cowork comes last in the technical setup of an enterprise rollout. Claude Cowork is the Anthropic product to which users delegate multi-step knowledge work, and an administrator should deploy it only after three things are confirmed working: identity, access controls, and connectors. Identity covers single sign-on (SSO) and the identity provider groups, access covers role-based access controls (RBAC), and connectors link Claude to tools such as Slack, Google Workspace, and M365.